To move a note from a drafts location to a final one, a game studio's tools developer has been copying the text into a new document in her Claude API memory store and deleting the old one.

A single request does the job. The beta Update a Memory endpoint takes an optional `path` body parameter, and sending a new value there renames the memory. The memory keeps its `id`, so anything that refers to it by ID keeps working. She can leave `content` out, which leaves the text unchanged.

```bash
curl https://api.anthropic.com/v1/memory_stores/$MEMORY_STORE_ID/memories/$MEMORY_ID \
    -H 'Content-Type: application/json' \
    -H 'anthropic-version: 2026-10-21' \
    -H 'anthropic-beta: agent-memory-2026-07-22' \
    -H "Authorization: Bearer $ANTHROPIC_API_KEY" \
    -d '{"path": "/lore/final/dragons.md"}'
```

On later edits that change only the text, she omits `path`, and the memory stays at its current path.